**How-to: support handoff and link handling in an iOS Zoom virtual-agent app**

These steps follow `js-bridge-patterns.md`, an iOS example in the virtual-agent skill of the partner-built Zoom plugin, found in Anthropic's knowledge-work-plugins repository on GitHub. The file's approach is to write JavaScript inside Swift strings for injection, so that events raised in the Zoom Campaign SDK web content reach native iOS code by way of `window.webkit.messageHandlers`.

**1. Define the handoff script.** Place the listener in a Swift multi-line string:

```swift
let handoffScript = """
window.addEventListener('support_handoff', (e) => {
  window.webkit.messageHandlers.support_handoff.postMessage(JSON.stringify(e.detail));
});
"""
```

**2. Match the names.** The window event is called `support_handoff`, and the native message handler that the script posts to carries that same name.

**3. Expect a JSON string.** The script posts `JSON.stringify(e.detail)`, so native code receives the event's `detail` in serialized form, without the rest of the event object.

**4. Set a URL handling policy.** The example file lists three routes for URLs:

- Trusted in-app routes are handled with `WKNavigationActionPolicyAllow`.
- A system-browser policy is handled with `UIApplication.openURL`.
- An in-app browser route is optional, and `SFSafariViewController` is named as one example of it.

The word "trusted" is the condition on the first route: `WKNavigationActionPolicyAllow` is assigned to trusted in-app routes specifically. An app that does not want an in-app browser can leave out the third route, since the Zoom plugin's pattern marks it as optional.